Two colleagues disagree about why a camping-gear comparison tool improved in round two. One credits the new prompt; the other suspects that some test cases ran on a different Claude model. They start grepping raw result rows to settle it.

The hillclimb report answers this directly. In the hillclimb/v2 `state.json`, every `Variant` (one round under comparison) has an optional field recording the distinct `row.model` values found in that variant's rows:

```ts
model?: string | string[],
```

The type allows either one string or an array of strings. When more than one distinct value is recorded, `report.html` shows a "mixed" chip for that variant. If round two carries the chip, its rows came from more than one model, so the score change cannot be pinned on the prompt alone.